**Scenario: letting a lead agent delegate to saved agents**

A developer has two saved agents in Claude Managed Agents, a tester and a summarizer, and wants a new lead agent to hand work to them. The request goes to Create Agent, `POST /v1/agents`, with the beta header `managed-agents-2026-04-01`.

Her first choice is the `multiagent` type. The parameter accepts `coordinator` or `multiagent_20261001`, and she follows Anthropic's recommendation to use the latter.

Delegation to session threads is controlled by the `subagents` member. While it is enabled, the lead agent can spawn threads, each running a predefined agent (a saved agent in `predefined_agents`) or an inline agent (one the lead defines when spawning the thread, which is never saved).

```json
{
  "model": "claude-sonnet-5-6",
  "name": "release-lead",
  "multiagent": {
    "type": "multiagent_20261001",
    "subagents": {
      "type": "enabled",
      "predefined_agents": [
        {"type": "agent", "id": "<tester-agent-id>", "version": 2},
        {"type": "agent", "id": "<summarizer-agent-id>"},
        {"type": "self"}
      ]
    }
  }
}
```

She fixes the tester at version 2. Any specified `version` has to be 1 or higher. For the summarizer she leaves `version` out, so the latest version is used. Each `id` must be between 1 and 128 characters. The `self` entry refers to `release-lead`, the agent that owns the configuration, and she does not need its ID because the server resolves `self` to a concrete agent reference.

Since she did not send `inline_agents`, it stays enabled, and the lead may also define unsaved agents for threads alongside the three listed entries.